An operations engineer named Tunde lets an agent clean up old build folders on a shared machine. He has two worries. A destructive shell command could run before anyone notices it, and when a cleanup goes wrong he has no record of which steps the agent took.

Both needs are covered by hooks in the Claude Agent SDK, which are callback functions that run on agent events. A hook can block a dangerous operation before it executes, whether that is a destructive shell command or unauthorized file access. Tunde would put this check on `PreToolUse`, the event that fires before a tool call. Hooks can also log and audit tool calls for compliance, debugging, or analytics. For his debugging record, he can attach a logging callback to `PostToolUse`, which runs after a tool call succeeds. Both events are available in Python and TypeScript.